"Follow your plant's lockout procedure before anyone works on this machine. This is not a safety assessment." Those two sentences are the required opening of each diagnosis written under `breakdown-diagnosis`, the machine-failure skill in Anthropic's Claude for Manufacturing plugin. Claude is instructed to include them in flagged and unflagged cases alike, and to keep any step that directs a person to the machine below them.